**`session_id` inside streamed SDK messages**

The `session_id` field in messages streamed by the hybrid (tier 1b) server of the "Hosting your agent" cookbook holds the UUID that the Python Claude Agent SDK generated, not the ID the caller put in the URL. A conversation posted to `/sessions/demo-1/messages` reported `77597263-a169-4236-b3d4-8ec14f90fd2b`. That value was identical on the first turn, on the follow-up and after the container was restarted. Callers cannot choose the SDK's ID; the server maps their ID to it.